The FiftyOne plugin in the Claude plugin marketplace has one stated prerequisite: the FiftyOne MCP Server, identified as `fiftyone-mcp`, must be running for dataset operations. The plugin's skills connect to this server, so a user who wants to work with datasets through the plugin needs it running first. FiftyOne is the open-source platform by Voxel51.